# Design note: Claude Tag access belongs to the channel

**Context.** Claude Tag puts Claude in Slack channels. Claude Tag connectors are what let a session act in an organization's own systems.

**How access is assigned.** An organization admin decides the scope of each grant. It can cover all of Slack, one workspace, or a single channel, and the admin can apply it directly or through a bundle.

**First consequence: requests are not portable.** The same sentence typed in two channels may accomplish different amounts, since one channel can hold a grant that the other lacks. Within a channel the picture is uniform: a new hire and a team lead who both tag `@Claude` there work with identical capability from the channel's grants.

**Second consequence: discovery goes through Claude.** What a person can open says nothing reliable about a session's reach. Sending `@Claude what can you access from this channel?` returns the current list in any channel. Anything Claude cannot reach was not granted to that channel. The options are to try another channel that may have it, or to ask an Owner or a Claude Tag admin of the Claude organization to add it.

**The separate track: personal connectors.** A connector on someone's own claude.ai account is a different thing from one an admin applies to a channel, and the two should not be confused when reasoning about access. Personal connectors operate in that person's one-to-one DMs with Claude. They can also come into play inside a channel, under two conditions: the task is that person's own, and the person has allowed Claude to use them.